A Claude Code update on Windows can fail twice in a row: the new version doesn't get moved into place, and the old version doesn't get put back. The result is a `%USERPROFILE%\.local\bin` directory without `claude.exe`. A backup remains there, although versions earlier than v2.1.281 could remove it while the executable was still absent. To spot the backup, look for a file whose name ends in a numeric timestamp and begins with `claude.exe.old.`.